**After an error the agent produced nothing more, but the session never left `running`. Bug?**

That can be expected behavior. With async tools in Claude Managed Agents (beta), the agent makes its tool calls from short scripts that it writes. A model refusal or an error can stop the agent while those scripts stay open, and the open scripts can keep the session `running`.

The status alone therefore doesn't tell you that the agent is still working. Treat this as a failure case that your client handles. Besides `stop_reason`, read `stop_details` on idle events (`stopDetails` in Java and PHP, `StopDetails` in C# and Go), and read `session.error` events as they come in on the stream.